Falling back on `"drop_block"` or `"error"` is not always possible. An application that keeps turns after compaction (Claude API beta) on Claude Haiku 5.5 or Claude Sonnet 5.5, with a thinking setting other than `{"type": "adaptive"}`, has to handle the matter itself. It either makes sure all conditions hold, such as unchanged `system`, `tools` and kept messages, or strips `thinking` and `redacted_thinking` blocks from the kept turns. The cause is that these two models support `block_binding` only alongside `thinking: {"type": "adaptive"}`.